**Q: I already paid to have Claude write context for every chunk before embedding. Do I need a second pass to generate context for keyword search?**

You can reuse what you have. In the Claude Cookbook guide "Enhancing RAG with contextual retrieval" (September 13, 2024), the BM25 keyword index is filled from the `metadata` of `ContextualVectorDB`, the Python class that stores the contextual embeddings. That metadata already holds each chunk's original text and its Claude-generated context. A short helper does the work:

```python
def create_elasticsearch_bm25_index(db: ContextualVectorDB):
    es_bm25 = ElasticsearchBM25()
    es_bm25.index_documents(db.metadata)
    return es_bm25
```

`ElasticsearchBM25` is the guide's wrapper around the Elasticsearch client. The helper creates one, indexes `db.metadata` into it and returns it, so one set of chunk context feeds both the embeddings and the keyword search.